A retired physicist with no institutional affiliation experiments with the Model Context Protocol (MCP) at home. She would like to talk with others applying it to science, but expects to need an invitation or an employer's name, and she cannot find a meeting calendar.

She needs neither an invitation nor an affiliation, because the MCP Scientific Computing Interest Group is open to anyone. To take part, she joins the #scientific-computing-ig channel on the MCP Contributors Discord, at https://discord.com/channels/1358869848138059966/1540132675174535228. The group's meeting is a Working Session, held for use-case sharing and technical discussion. The missing calendar has a simple explanation: the frequency and the duration of these sessions are both still to be determined.